Standalone Claude Design at claude.ai/design analyzes uploaded brand and product assets and extracts a reusable design system from them. It accepts four kinds of material. Codebases are linked or uploaded repositories, such as a React component library, from which Claude reads components and styles. Prototypes cover screenshots, web flows, and existing design files. Slide decks or documents can be as simple as a well-designed PowerPoint or PDF that reflects the brand. Individual assets include logos, color palette files, and typography specimens.